**Code review: the trust policy of the EFS transcripts and review roles**

The Amazon S3 Terraform file for a customer-held Enterprise Frontier Safeguards (EFS) bucket on Claude Platform defines two of its seven roles in their own resource, `aws_iam_role.transcripts_and_review`. Their names are `anthropic-efs-<role_digest>-transcripts` and `anthropic-efs-<role_digest>-review`.

**Dependencies.** This line ties the pair to the bucket policy and to the five roles for retained data:

```hcl
depends_on = [aws_s3_bucket_policy.retention, aws_iam_role.anthropic]
```

Destroying those five roles therefore removes the transcripts and review roles as well.

**Who may assume them.** A trust policy decides which principals can take on a role. The statement allowing Anthropic's `sts:AssumeRole` carries these conditions:

```hcl
Condition = {
  StringEquals = {
    "aws:PrincipalOrgID" = local.anthropic_aws_organization_id
    "sts:ExternalId"     = local.external_id
    "sts:SourceIdentity" = each.value.source_identities
  }
  ArnLike = {
    "aws:PrincipalArn" = each.value.caller_pattern
  }
  ArnNotLike = {
    "aws:PrincipalArn" = local.pathed_roles
  }
}
```

The organization ID, external ID and source identity (the caller's declared purpose) must all match. The caller's ARN has to fit the pattern belonging to that specific role, and it must stay outside the pathed-roles pattern. A second statement permits `sts:SetSourceIdentity` with the same tests, leaving out only the external ID.

**The Deny statement.** Removal gets separate protection:

```hcl
{
  Sid       = "OnlyNamedRolesMayRemove"
  Effect    = "Deny"
  Principal = { AWS = "*" }
  Action    = "sts:AssumeRole"
  Condition = {
    ArnNotEquals = {
      "aws:PrincipalArn" = each.value.removal_callers
    }
    StringEquals = {
      "sts:SourceIdentity" = each.value.removal_identity
    }
  }
}
```

A caller that passes every Allow condition is still blocked from using the removal identity when its ARN is missing from `removal_callers`.